The PandaDoc plugin is listed in the Claude marketplace at claude.com/marketplace/plugins/pandadoc. According to that listing, it lets users create proposals, quotes, contracts and NDAs (non-disclosure agreements) from their AI assistant. The same plugin can send those documents out for electronic signature, which the listing also calls eSign, and can track which recipients have signed. The listing page offers an "Add to Claude" button.